A pet-adoption site in PHP asks Claude to write a short bio for each animal. If the call fails for any reason, whether the network drops or the service rejects the request, the page should fall back to the shelter's own notes. The developer wants a single `catch` block instead of a long list.

The class to catch in the Anthropic PHP SDK is `Anthropic\Core\Exceptions\APIException`. The SDK throws a subclass of it in two situations: when it can't connect to the Claude API, and when the API returns an error response with a 4xx or 5xx status.

```php
try {
    $message = $client->messages->create(
        maxTokens: 1024,
        messages: [['role' => 'user', 'content' => 'Write a bio for Biscuit, a beagle.']],
        model: Model::CLAUDE_OPUS_5_6,
    );
} catch (\Anthropic\Core\Exceptions\APIException $e) {
    $message = null; // show the shelter's notes
}
```

Catching the parent class covers every one of those subclasses.